**How do I attach an image block on a `client.beta().messages()` request in Java? I can't find a beta version of the content-block method.**

The method name doesn't change between the two builders. In the Claude Java SDK, both the non-beta and the beta `MessageCreateParams` builders expose `.addUserMessageOfContentBlockParams(...)`. What differs is the element type of the list:

- The non-beta builder (`com.anthropic.models.messages`) takes `ContentBlockParam` items.
- The beta builder (`com.anthropic.models.beta.messages`) takes `BetaContentBlockParam` items.

For your image, build the item as `BetaContentBlockParam.ofImage(BetaImageBlockParam.builder()...build())`, where the dots stand for the image's own settings, and pass it in the list. The name `addUserMessageOfBetaContentBlockParams` looks plausible next to the beta types, but it is wrong on the beta builder.